**Reference: the 24 tools of Desktop Commander, compared by group**

Desktop Commander, an extension on the Claude marketplace, lets Claude work with files and the terminal on a user's local machine so that the user can build, explore and automate through natural language. Its marketplace listing names 24 tools. Sorted by what their names refer to, they fall into four groups of unequal size.

| Group | Count | Tools |
|---|---|---|
| Files and directories | 9 | `read_file`, `read_multiple_files`, `write_file`, `write_pdf`, `create_directory`, `list_directory`, `move_file`, `get_file_info`, `edit_block` |
| Processes and sessions | 7 | `start_process`, `read_process_output`, `interact_with_process`, `force_terminate`, `list_sessions`, `list_processes`, `kill_process` |
| Search | 4 | `start_search`, `get_more_search_results`, `stop_search`, `list_searches` |
| Configuration and usage | 4 | `get_config`, `set_config_value`, `get_usage_stats`, `get_recent_tool_calls` |

The file and directory group is the largest. It has two tools named for reading (`read_file` and `read_multiple_files`) and two named for writing (`write_file` and `write_pdf`).

The process and session group comes second in size. It includes two listing tools, `list_sessions` and `list_processes`, and two tools whose names refer to ending something, `force_terminate` and `kill_process`.

Search and configuration have four tools each. The search names follow a pattern of starting, fetching more results, stopping and listing. The configuration and usage group pairs `get_config` with `set_config_value`, and its other two members are `get_usage_stats` and `get_recent_tool_calls`.